**Keeping secrets in command output away from Claude**

The text printed by a shell command can include credentials or other secrets. With the Claude API's bash tool, that text reaches Claude only when the application returns it as `tool_result` content in the next request, so the application can clean it first. Secrets should be stripped out at that point, ahead of sending. This step, which supplements running the session in an isolated environment, is output redaction.